On her first day with a kiosk project for a hotel lobby, a C++ developer needs to start Zoom's video library in a Windows program. She wonders which setting cannot be skipped and how to get logs for later troubleshooting.

The Zoom Video SDK for Windows is initialized with a `ZoomVideoSDKInitParams` structure passed to `initialize`, which is called once. Its `domain` field, of type `const zchar_t*`, is required and is set to `L"https://zoom.us"`. The boolean `enableLog` enables logging, and `logFilePrefix` sets the log file prefix.

```cpp
IZoomVideoSDK* sdk = CreateZoomVideoSDKObj();
ZoomVideoSDKInitParams params;
params.domain = L"https://zoom.us";
params.enableLog = true;
params.logFilePrefix = L"kiosk";
ZoomVideoSDKErrors err = sdk->initialize(params);
```

The Windows API reference of the partner-built Zoom plugin, in Anthropic's knowledge-work-plugins repository, marks `domain` as the only required field of this structure.